**Denylist or allowlist for the web tools in Claude Managed Agents? A denylist seems far less work to maintain.**

Choose the allowlist whenever security is the goal. In Managed Agents (beta), `blocked_domains` on `web_search` or `web_fetch` blocks the hosts you list and their subdomains, and no other host. The content you meant to keep out can still reach the agent through web archives, caches, mirrors, or related domains you didn't list, so the denylist should not be relied on for security.

Use `allowed_domains` instead and name the hosts you trust. In Java and PHP the two settings are `blockedDomains` and `allowedDomains`; in C# and Go they are `BlockedDomains` and `AllowedDomains`.